When Anthropic has verified the identity of a plugin's developer, the Claude plugin marketplace shows the plugin under a developer tier called Verified. Among the listings with this tier is a shape illustration plugin that builds modular pattern tiles from shapes, repetitions, layout and palette. That plugin is Image Generator, made by MegaScenes, and its page displays Verified as the developer tier.